I'm curious how Mercado Libre settled on Claude Code. Did they look at other vendors, and what do they actually use it for?

They did look at others. Anthropic's case study says Mercado Libre evaluated multiple AI providers, searching for one that could autonomously handle more of its operational burden and make its engineering team more effective. Claude Code now carries the company's most demanding workloads, which the case study names as codebase migrations, automated code review and test generation. Mercado Libre also uses Claude Code for individual developer productivity, so it serves both the large organization-wide jobs and individual developers.